**A 403 on the home page under a custom name**

Marek, a platform administrator, points the internal name `inspector.example.com` at the machine running the MCP Inspector web client. Browsing by IP address works, but the new name returns `403` before any page appears.

The Inspector runs a `Host` header allow-list ahead of every route, including `GET /`. It answers `403` unless the `Host` is one of these:

- `localhost` or a `*.localhost` name
- an IPv4 or bracketed IPv6 literal
- the bind host
- the hostname of an `ALLOWED_ORIGINS` entry
- an entry of `MCP_INSPECTOR_ALLOWED_HOSTS`

The port is not compared. Marek's name matches none of these, so he adds it to `MCP_INSPECTOR_ALLOWED_HOSTS`. He should never add the hostname of a webhook tunnel to that variable or to `ALLOWED_ORIGINS`, since that would serve the page and its API token to anyone with the URL.